**Q: I'm lost among the config files in Anthropic's financial-services repository. Which one lists all the plugins, and where do personal settings go?**

The CLAUDE.md of anthropics/financial-services names these among its key files. `marketplace.json` is the marketplace manifest, and it registers all plugins with their source paths. `plugin.json` describes a single plugin: its name, description, version and component discovery settings. `mcp-categories.json` holds the canonical MCP category definitions, which are shared across plugins. Personal settings belong in files matching `*.local.md`, which hold user-specific configuration and are gitignored. So `marketplace.json` is the list you're looking for, and a `*.local.md` file is the place for your own configuration.